# Four mistaken assumptions about the Archive action on MCP tunnels

An MCP tunnel on Claude Platform (research preview, available by requesting access) routes traffic to MCP servers inside a private network. Habits from other tools lead to some wrong expectations about archiving one in the Claude Console.

**"Archiving removes the tunnel from the Console."** The record remains. Setting the filter on the MCP tunnels list to **Archived** or **All** displays it again.

**"If I can still see it, it can still be used."** Visibility and service are separate matters. A tunnel shown under the **Archived** filter accepts no connections, and the archive is permanent, so it does not return to service.

**"There will be a delay before it takes effect."** Nothing is deferred. **Archive** is an item in the tunnel's row menu, in the list on the MCP tunnels page, and choosing it stops the tunnel from accepting connections immediately. Whatever has to move off the tunnel should move before the menu item is selected, since the step is irreversible and offers no grace period.

**"Archiving is how I get rid of an old token."** A different control handles that. The tunnel token is what the tunnel stack, the software running inside the network, uses to dial in. To replace it, open the tunnel's detail page and click **Rotate token** in the **Connection** section.

| | **Rotate token** | **Archive** |
| --- | --- | --- |
| Location | Tunnel detail page | Row menu in the tunnel list |
| Effect | Invalidates the current token and issues a new one | Stops the tunnel from accepting connections |
| Timing | Established cloudflared connections are not severed and can drain after a redeploy | Immediate |
| Afterward | The tunnel stays in use with the new token | The tunnel is permanently out of service |